# How to turn on MCP tool search where Claude Desktop on 3P leaves it off

MCP tool search keeps MCP tool schemas out of the context window until they are needed, instead of inlining all of them. It sends experimental request headers and fields, which your gateway or provider must accept.

**1. Confirm that your third-party (3P) deployment is one where the feature starts off.** There are three kinds:

- Microsoft Foundry
- A Claude apps gateway whose policy has `code` settings
- A provider other than **Gateway** with a custom base URL that isn't at Amazon's or Google's own host

**2. Know what requests already carry.** These deployments suppress Claude Code's other experimental beta features too, apart from the provider's Auto mode review and the per-turn control and thinking values. In Claude Desktop 19.28495.1 or later, sessions on newer models such as Claude Sonnet 5.5 put `per-turn-control-2026-07-01` in the `anthropic-beta` header unless `toolSearchEnabled` is `false`. From Claude Desktop 20.24353.0, those sessions can add `thinking-token-count-2026-05-13` and `thinking-display-updates-2026-08-18`.

**3. Check your proxy or provider before changing anything.** On these deployments, enabling the key lifts the experimental-beta suppression for the sessions. Requests then also include Claude Code's other experimental beta headers and fields for that provider. If the proxy or provider doesn't forward and accept them, requests can fail with HTTP 400. Continue only if it handles what it will receive.

**4. Set `toolSearchEnabled` to `true`.** Don't use the `ENABLE_TOOL_SEARCH` environment variable for this: setting it to `true` leaves tool search off on these deployments.